# Custom roles on Claude Enterprise plans: an introduction

A custom role is a bundle of permissions that an organization defines for itself in order to decide which Claude features its members can reach. The feature is available to organizations on the Enterprise plan, and roles are managed in Organization settings > Roles. Three kinds of people can manage them: Owners, Primary Owners, and members holding a custom role whose Identity & Access permission is set to "Can manage."

The permissions inside a role can grant or restrict capabilities, meaning product features such as chat, Claude Cowork, unified Claude, Claude Code, and web search. They also cover the connectors that the organization has added, with Slack and Google Drive as typical examples. One role might therefore include Claude Code and the Slack connector, while another includes chat and Google Drive but leaves Claude Code out.

Roles can carry admin permissions as well. An admin permission opens a particular administrative area, such as billing, identity, or privacy, to a member who is not an Owner. When an organization wants a role to hold everything an Owner can administer, the Owner access permission grants all of an Owner's admin permissions.

One condition limits who is affected. Custom roles apply only to members whose role is set to "Custom." A member with the User, Admin, or Owner role draws permissions directly from that role, so editing a custom role changes nothing for that person. An Enterprise administrator who restricts web search in a custom role should expect the restriction to reach "Custom" members and to leave members with the User, Admin, or Owner role untouched.